How far did the change miss, compared with the noise in the measurements? That question sorts the single changes that were not kept in a measured latency search on a Claude API workload. Failing the quality bar or a limit on the second wait by more than the noise earns "dropped", as does a measurable worsening of whatever the change aims at. Quality inside the noise of the bar, or seconds inside the noise, earns "can't tell"; a favorable point estimate is the condition for such a change to continue.